**Budget cap: effect on new calls and on messages**

The budget cap of a Claude Managed Agents (beta) session with async tools affects the primary thread in three ways once it stops the turn. New calls from scripts fail, and these failures have no event. The next message that you send gets a 400 error. A message that the API accepted just before the cap isn't read right away: it waits at least until you raise the budget or remove it.